**Q: I went back to a Claude Code session from a couple of months ago, tried to rewind, and got `No files were restored`. What happened?**

Most likely the file snapshots for that checkpoint (a restore point for files Claude edits) no longer exist. Claude Code runs a cleanup called the retention sweep, which removes a session's file snapshots. By default that happens roughly 30 days after the session last saved a snapshot. If you rewind to a checkpoint whose snapshots have already been swept, the rewind can fail with `No files were restored`.

To hold on to snapshots for a longer period in future, set `cleanupPeriodDays`.